Retries drive up output tokens in a computer use loop, so a configuration that makes fewer mistakes can end up using less. Anthropic's internal benchmarking of the `computer_20251124` tool (beta header required) suggests this effect on Claude Sonnet 4.6 and Claude Opus 4.6: one setting uses fewer output tokens than switching thinking off altogether. For loops where cost matters on either model, that setting is a strong choice, and it is `effort` set to `low`.